**Q: My MCP server answers 403 `insufficient_scope` for all tokens, but I'm sure the scope was granted. Is the authorization server broken?**

Possibly not. The error means that the token's `scope` claim doesn't contain the scope your Model Context Protocol (MCP) server requires, which is `mcp:tools` in the MCP authorization guide's example servers. Authorization servers differ in how they write scopes into a token:

- Some use another claim, such as `scp`.
- Some use an array instead of a string.
- Some use a shorter name than the one clients request.

Decode a token to see which case applies, then change the code in your server that reads the claim. If the token has the shorter name, convert it to the full name in that same code.